A developer at a newspaper has copied the newsroom's workspace ID and a channel ID out of Slack. She plans to use them in every Terraform block that configures Claude there, but the two Claude Tag resources in the Anthropic Terraform provider identify things differently. Claude Tag's API is in beta and limited to Claude Enterprise organizations.

Her Slack IDs suit `anthropic_beta_claude_tag_slack_channel`, which takes Slack's own workspace and channel IDs in its `slack` argument.

The `anthropic_beta_claude_tag_slack_workspace` resource expects something else: the workspace's Claude Tag ID, which starts with `slws_`, passed in `id`. She can get it from the data source of the same name, whose `find_one_by` argument finds the `slws_` ID from Slack's own IDs.